**Annotated template: reporting a Claude API effort sweep**

A sweep report tells the team what happened when one set of sample requests ran at several levels of `output_config.effort`, the parameter that scales thinking and tool-call depth. The notes under each heading explain what belongs there.

**Change under test.** Name one change only. Effort and budgets are the first cost levers that give up capability in exchange for savings, which separates them from free wins such as prompt caching and batch processing. They are evaluated against the eval singly, so a report that also changes the prompt covers two experiments.

**Run order.** Confirm that every request completed at one setting before the next setting began, and that the order was stable. This is what makes cache reads comparable between settings.

**Cache meters.** Give the cache usage per setting. When the meters differ materially despite the ordering, state it plainly and put more weight on output-side cost in the conclusion.

**Excluded requests.** Say how tools that mutate real state were handled: a scratch environment or stubs. If some requests could not be made safe and were left out, list them, so that readers know the sweep covered only the safe ones.

**Flipped tasks.** For a mixed curve, where some tasks pass at one setting and fail at another, name each task. These are the ones to consider for re-running failures at higher effort, or for varying effort between user turns with the per-message form, which keeps the cached prefix where it is accepted.

**Artifacts.** Record where the sample and the outcome check are stored, and keep them there.